Tripled damages under 35 U.S.C. § 284 are the consequence of willful patent infringement, and willfulness can follow from learning of a patent and going ahead regardless. Infringement itself is strict liability. Both warnings come from the fto-triage skill in Anthropic's claude-for-legal repository, the ip-legal plugin's freedom-to-operate triage, which gives them while explaining that its output is not a freedom-to-operate opinion.